`tool_choice` invalidates the messages level of the Claude API prompt cache whenever its value changes between requests. Some applications still need to vary it in the middle of a conversation. In that case, consider putting `cache_control` breakpoints, written `{"type": "ephemeral"}`, before the point where the variation happens. The cache follows the prefix order `tools` → `system` → `messages`, and this particular change hits the messages level.